A developer on a news-digest product heard that the Anthropic SDK can retry declined requests on another model. She sends her requests through `client.beta.messages`, yet a response with `stop_reason: "refusal"` reached her code and nothing was resent. Her Python client was created with a bare `Anthropic()`.

The missing step is registration. The feature is the refusal-fallback middleware, which sends a request that Claude declined to a fallback model. The SDK includes it, but it is inactive by default and runs only if you register it.

Middleware, code that runs before a request is sent and after the response arrives, is registered when creating the client. Python takes a `middleware=[first, second]` list, TypeScript and Ruby take `middleware: [first, second]`, and Go uses `option.WithMiddleware(first, second)`. Once she registers the refusal-fallback middleware, declined requests sent through `client.beta.messages` can go to a fallback model automatically.